Amazon Bedrock and Claude Platform on AWS both offer token counting, the feature that estimates a message's input tokens before it is sent to Claude. On each of these two platforms it comes through the Messages API and covers all models. Amazon Bedrock (bedrock-runtime) is listed as a separate platform with narrower support: token counting works there for only a subset of models, so its coverage should not be confused with that of Amazon Bedrock.